Preparing a Python notebook for Anthropic's Retrieval Augmented Generation (RAG) example with Claude takes seven package installs. `%pip install anthropic` and `%pip install voyageai` come first. They are followed by `%pip install pandas`, `%pip install numpy`, `%pip install matplotlib` and `%pip install seaborn`, and the last is `%pip install -U scikit-learn`. Together these commands make up the setup cell of the Claude Cookbook RAG guide published July 2, 2024.